An inventory developer at a furniture retailer, Lucía, wants Claude to look at a product photo and answer a question about it. She assumes she will need to send the picture and the question separately and somehow link them.

One message is enough. In Claude on Amazon Bedrock, the `content` field of a message is a list precisely because a single message can carry several kinds of content: text, images or other media types. That design is what makes multimodal requests possible.

Even a text-only message uses the list, shown here as the Python dictionary given to boto3's `converse` method:

```python
user_message = {
    "role": "user",
    "content": [{"text": "What's in this image?"}]
}
```

For her photo, Lucía puts an image block ahead of that text block in the same list. The image block states the format, png, and supplies the source bytes.